To save a machine, an e-commerce engineer wants to put his queue-monitoring cron job on the same server where a catalog-cleanup agent executes shell commands. All it would take is exporting the company's API key there.

That placement is the thing to avoid with Claude Managed Agents (beta) self-hosted environments. The monitoring and control endpoints, work `stats` and work `stop`, are control-plane calls that authenticate with `x-api-key` and carry the `managed-agents-2026-04-01` beta header. The worker host is where the agent's tool calls run. Setting `ANTHROPIC_API_KEY` on it exposes an organization-scoped credential to those tool calls.

The cron job belongs on a different machine, such as an operations server or the application backend, with `ANTHROPIC_API_KEY` set there. From that machine it can run `ant beta:environments:work stats` or `ant beta:environments:work stop`. The worker host polls Anthropic's queue with its environment key, `ANTHROPIC_ENVIRONMENT_KEY`.